**Comparing three kinds of documentation in a generated data skill: terms, metrics and freshness**

The skill template used by data-context-extractor, a skill in the data plugin of Anthropic's anthropics/knowledge-work-plugins repository, records company knowledge in several formats. Business Terminology, Key Metrics and Data Freshness each describe a different thing and ask for different fields.

| Template section | One entry describes | Layout | Fields |
|---|---|---|---|
| Business Terminology | A term or acronym | Table | Term, Definition, Notes |
| Key Metrics | A metric | Heading with a bullet list | Definition, Formula, Source, Time grain, Caveats |
| Data Freshness | A table | Table plus a query | Table, Update Frequency, Typical Lag |

Business Terminology explains words. An acronym's definition gives its full name and an explanation, and the Notes column carries context or gotchas. Links between entities are kept elsewhere, under Entity Disambiguation, where each pair is recorded with its relationship type and join key.

Key Metrics has the most fields of the three. Definition is a plain-English explanation, while Formula is the exact calculation. Source takes the form `[TABLE_NAME].[COLUMN_NAME]`. Time grain is daily, weekly or monthly, and Caveats collects edge cases or gotchas.

Data Freshness concerns timing. Besides stating how often each table updates and how far it typically lags, it supplies a query for checking a table directly:

```sql
SELECT MAX([DATE_COLUMN]) as latest_data FROM [TABLE]
```

Two of the three give warnings a dedicated place, namely Notes for terms and Caveats for metrics. Of these three, only Data Freshness includes a SQL block in the template.